**Q: I'm new to Claude Tag and want a personal workspace channel in Slack. How do I get Claude into it, and should I make it private since it's just for me?**

Create a Slack channel, then add Claude by running this in it:

```text
/invite @Claude
```

Make the channel public unless the work needs to be private. A public channel lets teammates find the work and join it, which matters once a scratch question grows into something shared. Forking a thread into a team channel with `!fork` also requires your own channel to be public.

Memory doesn't depend on this choice. Public or private, the channel keeps its own channel memory, the record of what Claude learns there that later threads build on.